`--bg`, or its long form `--background`, is the Claude Code flag that starts a session directly in the background, where it keeps running without a terminal attached. The same characters may also appear inside a prompt, and Claude Code delivers such a prompt as typed. In this command only the first `--bg` acts as the flag:

```bash
claude --bg "find out why --bg sessions are slow to start on this machine"
```

One background session starts, and the second `--bg` belongs to its prompt. A reply consisting of `--bg` that you send to a background session is likewise delivered as typed.